Reformatting one file, or replying to a single question about a short document, leaves a Claude Managed Agents (beta) agent with nothing to split among other agents. Work of that kind is done by the agent alone. It needs no roster of delegates (`subagents.predefined_agents`) and no dynamic workflows, the background programs that run many agents. The condition for question-answering agents is that the answer requires no fan-out. An agent that does hand a question's reading to copies of itself falls outside this case and gets a roster with workflows disabled.